# `skillOverrides` in user, project and local settings

`skillOverrides`, the Claude Code setting for skill visibility, is matched against skill names only when it appears in user, project or local settings. Aliases aren't followed there. An entry for `review` in one of those places applies to a skill named `review`, and it doesn't reach the bundled `/code-review` through its `/review` alias.